The figure of 98% positive developer feedback on AI comments appears as a headline number in an Anthropic customer story, placed beside a 70% reduction in over-inferencing rates. These two statistics lead the Claude Platform case study about Decagon, the customer support software company whose Claude-powered AI agents deliver personalized service to enterprises' customers 24/7.